To shrink a listing of Claude Enterprise sessions from users' machines, reach for a time window. The four `created_at` bounds (`created_at.gte`, `created_at.gt`, `created_at.lt`, `created_at.lte`) and `updated_at.gte` are available for that purpose. Results span all linked organizations readable by the key, and they carry session metadata rather than transcripts. Narrowing by a user or an organization is something the Compliance API's remote session list supports; the local one at `GET /v1/compliance/apps/sessions/local` does not.